GREEN is the "route to signature" result of the nda-review skill in Anthropic's commercial-legal plugin (claude-for-legal repository), which triages inbound non-disclosure agreements. An NDA qualifies when two conditions hold: it satisfies every position in the team's playbook, and no term triggers a RED flag (the stop-and-talk-to-legal result) under that playbook. Before calling GREEN, Claude is instructed to confirm each check against the plugin's config file, `~/.claude/plugins/config/claude-for-legal/commercial-legal/CLAUDE.md`.